`usage` is the total of the turn when the Anthropic Ruby SDK's `BetaAutoResumeMiddleware` is active. This beta middleware may send several requests to finish a turn that stopped early. There is one exception to the total: if more than one model served the turn, `usage` covers only the last model, and `usage.iterations` covers them all.

```ruby
message.usage            # total of the turn; last model only if several served it
message.usage.iterations # all models
```